**Briefing for engineering leaders: Anthropic's four priorities for 2026**

*Background.* On January 21, 2026, Anthropic published an article introducing its 2026 Agentic Coding Trends Report. The report concerns agentic coding, in which AI agents write code under the coordination of engineers. Its eight predicted trends fall under three headings: foundation (changes to how development happens), capability (expansion of what agents accomplish) and impact (effects on business outcomes).

*Key evidence.* The article cited research from Anthropic's Societal Impacts team. Developers used AI in roughly 60% of their work, yet they reported being able to "fully delegate" only 0-20% of tasks. Anthropic concluded that the transformation relies on active collaboration. AI acts as a constant collaborator, but effective use of it requires supervision, validation and human judgment.

*Priorities.* For organizations planning 2026, Anthropic named four areas that it said demand immediate attention:

1. Mastering multi-agent coordination.
2. Scaling human-agent oversight through AI-automated review.
3. Extending agentic coding beyond engineering teams.
4. Embedding security architecture from the earliest stages.

*Status of these claims.* The eight trends are Anthropic's predictions as of January 2026, and the four priorities are its recommendations. The share of tasks that could be fully delegated is what developers themselves reported.